**Comparison: grades 6–8 and grades 9–12 science in `k12-lesson-plan-creation`**

Anthropic's `k12-lesson-plan-creation` skill, in the anthropics/k12-teacher-skills repository, gives both bands six phases but changes their emphasis. The middle school band is integrated and quantitative, with formal argumentation. The high school band is built around mathematical modeling, societal dimensions and sustained investigation.

| Order | Grades 6–8 | Grades 9–12 |
|---|---|---|
| 1 | Launch Phenomenon | Launch Phenomenon |
| 2 | Investigation | Investigation |
| 3 | Argumentation Discussion | Scientific Argumentation |
| 4 | Claim-Evidence-Reasoning Explanation | Explanation/Modeling |
| 5 | Model Revision | Science-Society Connection |
| 6 | Formative Check | Formative Check |

**Argument.** Both bands give it 15 minutes. In grades 6–8 the teacher facilitates while students defend claims with specific data points. In grades 9–12 the discourse runs from student to student, and the teacher probes but does not direct. High school students cite quantitative evidence, evaluate competing explanations or models, and must face the question "What evidence would make you change your mind?" The class always debriefs how well it argued as well as what it concluded, asking for instance, "Whose idea changed because of someone else's evidence?"

**Written explanation.** Grades 6–8 spend 10 minutes on it, and grade 8 introduces rebutting an alternative explanation. Grades 9–12 spend 15 minutes on a sustained explanation or formal model, which may be a mathematical model, an explanation citing quantitative evidence or a solution with engineering justification. Acknowledging a counterclaim or alternative model is required.

**Limits of knowledge.** Middle school model revision asks what the model still does not explain. High school makes explicit uncertainty a non-negotiable: lessons acknowledge where models fail, where data is limited and what is still unknown, since treating science as settled facts undercuts the standards' epistemic goal.